**What does the release-notes routine cost?**

Gustavo, a technical writer, drafts release notes with a Claude Code skill he wrote and starts with a `/` command. It sometimes hands work to subagents. He has been noting total spend before and after each run to estimate the price.

The `skill.name` attribute on Claude Code's OpenTelemetry cost counter, `claude_code.cost.usage`, replaces that arithmetic. It records the skill active for the request, set by the Skill tool or a `/` command, or inherited by a spawned subagent. Filtering on his skill's name therefore also captures subagents that inherit it.

Built-in, bundled, user-defined, and official-marketplace plugin skill names appear verbatim, so his does. Third-party plugin skill names can be replaced with `"third-party"`, though from v2.1.348 they can appear verbatim when `OTEL_LOG_TOOL_DETAILS` is unset. With no skill active, the attribute is absent.